Can your end users send open-ended prompts and get open-ended output back? If you serve Claude to customers and want them to use Enterprise Frontier Safeguards (EFS), a beta feature under which you or they hold the safety data, you answer this question early. Your answer helps decide which of your customers have to be eligible for EFS. A yes puts your product in the category that Anthropic calls promptable, and the other category is called non-promptable.